With a fixed testing allowance nearly spent, the engineer on a school-lunch menu planner built on the Claude API counts more test cells than he can pay for: several sets of changes across several setups. He is tempted to delete setups first.

A measured latency search, which weighs many speed changes on an eval, cuts in the other order. When the budget cannot hold all the combinations, changes go first. The ones retained are those with the largest measured effects and any that moved the second wait, the wait other than the one being optimized. Only then are configurations (mixes of model, effort and thinking) cut, keeping the best for each of the two results: the one at no more than today's cost per task and the one within the cost limit. The money held back for the final re-run stays protected.